Removal from a Linked billing app's **Test users** list (Claude Platform OAuth, beta) ends every connection to the app that the removed person approved. New requests that bill the affected organizations typically stop within about 10 seconds and are refused with `user_profile_billing_not_authorized`. Take particular care while Anthropic is reviewing a change to a live app, because the ended connections can then include one to a customer's organization.